**Q: Suppose `meeting.rtms_started` shows up and nothing in my bot was waiting for that meeting. Does the sample Zoom bot still connect? I think it does.**

It does. When the event arrives, the RTMS (Real-Time Media Streams) bot example in the partner-built Zoom plugin for Claude, in anthropics/knowledge-work-plugins, pulls `uuid`, `signaling_url`, `media_url` and `session_key` from `event.payload.object` into an `rtmsInfo` object. It then checks `pendingConnections`, a Map of waiters keyed by meeting UUID. A matching waiter gets resolved and removed; with no waiter, the handler calls `connectToRTMS` itself.

```javascript
const waiter = pendingConnections.get(rtmsInfo.meetingUuid);
if (waiter) {
    waiter.resolve(rtmsInfo);
    pendingConnections.delete(rtmsInfo.meetingUuid);
} else {
    // No waiter - proactive start
    connectToRTMS(rtmsInfo);
}
```